**`EVAL_*` variables and the shell allowlist in plugin evals**

`EVAL_*` variables are the way to pass custom values from your shell into a `claude plugin eval` run (Claude Code v2.1.269 or later). A run inherits only an allowlist: basics such as `PATH` and locale, proxy and certificate settings, the variables that select and authenticate your model provider, most `ANTHROPIC_*` and `CLAUDE_CODE_*` configuration, and `EVAL_*` itself. Anything else the plugin needs, such as a toolchain setting, must be exported with the `EVAL_` prefix.

```bash
export EVAL_TOOLCHAIN=stable
```